**Q: Judge statistics, deadline math, odds of winning a motion: does the CoCounsel Legal plugin for Claude handle any of these?**

None of the three. The README for the CoCounsel Legal plugin in Anthropic's claude-for-legal repository says not to use it for the following:

- **Analytics requests**, such as "How often has Justice Scalia ruled in favor of...?"
- **Calculations**, such as "What is the last possible filing date if...?"
- **Outcome predictions**, such as "How likely is plaintiff to prevail on summary judgment?"

Information about specific judges, attorneys or parties is on the same list of exclusions. The plugin's Westlaw Deep Research is aimed at questions about U.S. law itself, for example how courts have ruled on an issue or which standard governs it in a particular jurisdiction.